Access Transparency, which records Anthropic personnel access to covered data, follows different rules for a company that offers the beta Enterprise Frontier Safeguards (EFS) to its customers. Those rules apply only in the organization that carries the customers' traffic. The exception holds on Claude Platform, on Claude Models on Google Cloud (Anthropic managed) and on Claude Platform on AWS.